# Worked example: estimating cost on Claude Opus 5.5 and Claude Sonnet 5.5

A team runs a knowledge-work agent on the Claude API. Each month it uses 10 million uncached input tokens, 2 million output tokens and 50 million cache-read tokens (prompt tokens served from the prompt cache). The team compares two previous-generation models that are both still served. Cache writes are left out of this estimate.

**Claude Opus 5.5** succeeds Claude Opus 5 for long-running agentic coding and knowledge work, at a lower price of $4 / $20 per million tokens (MTok) with cache reads at $0.20.

- Input: 10 × $4 = $40
- Output: 2 × $20 = $40
- Cache reads: 50 × $0.20 = $10
- Total: $90

Token counts measured on Claude Opus 5 carry over, because Claude Opus 5.5 has the same tokenizer, along with the same 1M context, 128K output and feature set.

**Claude Sonnet 5.5** keeps Claude Sonnet 5's $2 / $10 per MTok, with cache reads changed to $0.10. Assuming the same token volumes:

- Input: 10 × $2 = $20
- Output: 2 × $10 = $20
- Cache reads: 50 × $0.10 = $5
- Total: $45

Claude Sonnet 5.5 runs adaptive thinking by default at effort `high`, and its effort levels are recalibrated, so the team should measure output volume on that model.

**Correcting older counts.** Suppose the volumes had come from Claude Sonnet 4.6 logs. Claude Sonnet 5 introduced a tokenizer that yields about 30% more tokens for the same text, and Claude Sonnet 5.5 uses it too. The 10 million input tokens become roughly 13 million, or about $26. A 600K-token document grows to about 780K, which still fits the 1M window of either Claude Sonnet 5 or Claude Sonnet 5.5.